**Lower effort scored slightly under baseline on our eval. Keep or reject?**

That depends on the quality bar you set for the Claude API application. Latency changes such as a lower effort level or a smaller model can alter the answers, so each one is judged by your eval (the project's scored test set). The default bar is a score no worse than today's, within the noise, meaning normal run-to-run variation. A dip inside that variation passes, and a dip beyond it fails.

If you have decided that some quality loss is acceptable, a floor applies instead: the number you chose or, when you chose none, the eval's passing score. With no eval at all, quality can't be judged, so the change stays a proposal and its timings are labeled "quality not checked".